A compaction pause at a token threshold is one of three situations, besides a plain client-written summary, in which kept turns end up with invalid thinking on Claude models with preserved thinking, such as Claude Fable 5.1. The other two are turns Claude produced while your own code was summarizing in the background, and turns that follow a cut in the conversation. In each case, the thinking blocks in those turns fail the prefix check, the test of sent-back thinking against the conversation it came from.